**`updatedPermissions` size limit**

`updatedPermissions` is the list of updates in a permission answer in the TypeScript Claude Agent SDK. Version 0.3.295 gave it a ceiling: an answer whose list holds over 4,096 updates, rules and directories began counting as a denial. Version 0.3.296 extended the parsing used for live answers to answers that arrive after a restart. For those, over 4,096 entries also counted as a denial, and a malformed list was ignored as a whole.